**Tracing Claude's statements to cited text**

After Claude answers a question with its built-in web search tool, a reader may ask which specific text backs up a particular claim. A list of result titles and links shows what the search found, while the supporting text is given by the response's citations. For developers working with Claude on Google Cloud's Vertex AI, those citations appear under the type `CitationsWebSearchResultLocation`.